**Our Microsoft Foundry gateway adds the `Authorization` header itself. Do I have to put some placeholder key in Claude Code so it has a credential to send?**

No placeholder is needed. For an LLM gateway (your organization's proxy to Foundry) that injects its own `Authorization` header, set `CLAUDE_CODE_SKIP_FOUNDRY_AUTH=1` and leave both `ANTHROPIC_FOUNDRY_API_KEY` and `ANTHROPIC_FOUNDRY_AUTH_TOKEN` unset:

```bash
export ANTHROPIC_FOUNDRY_BASE_URL=https://llm-gateway.example.com/foundry
export CLAUDE_CODE_SKIP_FOUNDRY_AUTH=1
export CLAUDE_CODE_USE_FOUNDRY=1
```

With that configuration, Claude Code's requests carry no Azure credential. An `Authorization` header that you provide yourself is kept intact, for instance one set through `ANTHROPIC_CUSTOM_HEADERS`, the variable that adds extra headers as `Name: Value` pairs, one per line.